**I compare `aud` to my gateway URL as a plain string and Claude Tag's tokens never match. What's going on, and how long are the tokens valid anyway?**

The `aud` claim in a Claude Tag gateway token is a JSON array with one element, not a bare string. Use your JWT library's audience option instead of comparing by hand. The expected value is your gateway address as the console stores it, for example `https://gateway.example.com`. The console converts the host to lowercase, so configure the lowercase form.

Tokens expire 10 minutes after they're issued. Have the gateway check the `exp` claim, allowing up to 60 seconds of clock skew.